**Limits on grouping by project or project tag**

Grouping limits restrict how a Usage and Cost Analytics API request can group its results by project or by project tag, a reporting feature that is in beta on Claude Platform. When a request breaks one of them, the API returns a `400` error, and the error message states which limit applies. The fix is to change the request so that it fits that limit.